**Keys that autocomplete offers but the response lacks**

Olumide's editor suggested `systemTools` while he was writing a token breakdown for his newsroom's editing agent. He used it, and the code raised a `KeyError` on every run.

The Python Agent SDK declares several optional keys on `ContextUsageResponse`, the result of `ClaudeSDKClient.get_context_usage()`. Three of them, `deferredBuiltinTools`, `systemTools` and `systemPromptSections`, are declared in the type but absent from the response, so he should remove code that depends on them.

The remaining optional keys are `autoCompactThreshold`, `slashCommands`, `skills` (skill usage with a frontmatter breakdown), `messageBreakdown` (message tokens by type) and `apiUsage`. Any of these may be missing, so `.get()` is the safe way to read them:

```python
def extras(usage):
    return {
        "threshold": usage.get("autoCompactThreshold"),
        "skills": usage.get("skills"),
        "messages": usage.get("messageBreakdown"),
    }
```